A game studio's LLM gateway holds each contractor to a daily dollar cap and a monthly one. Rafael, the tools engineer, hoped to see both in Claude Desktop's **Settings > Usage**, but the app displays a single one.

That is how the app treats spend limits. In the gateway's reply to `GET /api/oauth/usage`, the `group` field of a `spend` entry gives the period: `daily`, `weekly`, or `monthly`. Claude Desktop shows one spend limit, the one marked `"is_active": true`. Rafael decides that contractors care most about the daily cap and marks that entry:

```json
{
  "kind": "spend",
  "group": "daily",
  "percent": 54,
  "resets_at": "2027-01-06T00:00:00Z",
  "is_active": true
}
```

The amounts in the `extra_usage` object belong to that same spend limit, so he fills them with the daily figures. The share that contractors see comes from `utilization` there.